**Q: My remote MCP server loads fine from my laptop on the office network. Since the connection comes from my machine, adding it to Claude by URL should just work, shouldn't it?**

The connection doesn't come from your machine. When you add a remote Model Context Protocol (MCP) server to Claude as a custom connector, Claude connects to it from Anthropic's infrastructure. What counts is whether Claude can reach the server from the public internet on port 443. If the server isn't open to the internet, you have two paths. For a server on your private network, Enterprise plan customers can see whether an MCP tunnel fits. For a server behind a firewall, allow the outbound ranges on Anthropic's IP addresses page.